To catch inconsistencies in LLM-assigned interview themes, a person checked a minimum of 10% of each one. What that evaluator found led to edits in the rubric that guided the coding. Any dimension touched by the edits was coded again from start to finish under the new rubric, and the resulting data sets all went back to a human for review and analysis. Anthropic followed this sequence for its September 2026 Education Report on Claude Academy participants, "How people check Claude's work".